"It's easy!" opens nearly every help article that a support writer has inherited at an accounting software firm, and some customers reply that they did not find it so. She is looking for a better word. The brand-review skill in the marketing plugin of Anthropic's knowledge-work-plugins repository recommends writing "simple" or "straightforward" instead of "easy". Its stated reason is that what is easy varies by person. The recommendation sits in the skill's inclusive language guidance, part of its reference material on terminology. Applied to her articles, a line such as "Connecting your bank is easy" becomes "Connecting your bank is straightforward", and a heading about an "easy setup" becomes one about a "simple setup".